**Q: How do I turn off, remove or tweak the Explanatory Output Style plugin?**

The plugin's README in Anthropic's `anthropics/claude-plugins-official` repository gives one option for each need:

- **Disable** the plugin, which keeps the code installed on your device.
- **Uninstall** the plugin, which removes the code from your device.
- **Update** the plugin, which in the README's sense means creating a local copy of it that you can personalize.

The difference between disabling and uninstalling is whether the code stays on the device. For the local copy, the README offers a hint: ask Claude to read https://docs.claude.com/en/docs/claude-code/plugins.md and set it up for you.